Keeping existing instrumentation, such as Sentry's `httpx` integration, working with the `anthropic` Python SDK 1.x is a matter of import order, with no replacement package. The SDK's requests go through the fork `httpx2`, so `httpx` must resolve to that fork before `httpx` or any library that patches it is imported. Swapping in something named `*-httpx2` is the wrong route; confirm that any such name is a real, populated release before relying on it. The entry point of the application starts with `httpx2.alias_httpx()`.

```python
# first lines of the entry point
import httpx2

httpx2.alias_httpx()
```